A sailing-weather briefing service is adding an option for marinas to pay for their own Claude usage. The developer maintains one shared HTTP wrapper and wonders whether every Claude API call now needs an opt-in flag, including the forecasts that the service keeps paying for.

The option is Linked billing, whose status on the Claude API is beta. Its beta header value is:

```
user-profiles-billing-2026-10-01
```

Only requests whose body contains `billing_policy`, the field that decides who pays, need that header. The wrapper can attach it whenever it adds `billing_policy` and leave other calls alone. A request without `billing_policy` is paid by the developer and needs no such header.

Keeping this logic in one place helps, because Linked billing is part of Claude Platform OAuth, a prerelease Beta Service. Endpoints, parameters, and behavior can change during the beta, and it might not be suitable for production use.